**Q: I assume Jentic only helps if I already know the name of the API I want. Is that how it works in Claude?**

No, a name isn't needed. With Jentic, listed in the Claude marketplace, a user describes what they are building in plain language and gets back the APIs that fit that description. The results come with three kinds of detail: endpoints (the addresses a program calls), auth (how a caller authenticates to the API), and rate limits (caps on how many requests are allowed in a period). Jentic draws these matches from the more than 10,000 APIs that it makes searchable from inside Claude.